Ninety days is the default look-ahead for the IP deadline report, which sorts items by urgency into lapsed/grace, due within window, upcoming, agent-managed and unknown. A user who wants a different horizon, typically 30, 60, 90 or 180 days, passes `--days`. Claude is instructed to put the work-product header at the top and a caveat about verifying deadlines at the bottom every time. This is the `--report` mode of the portfolio skill in Anthropic's claude-for-legal ip-legal plugin, and it is also what runs with no arguments:

```
/ip-legal:portfolio
```